**Q: I assume my existing requests that set a manual thinking budget will keep working when I switch to Claude Sonnet 5. Safe assumption?**

No, those requests will fail. Manual extended thinking with `budget_tokens` is removed in Claude Sonnet 5, and using it returns a 400 error. The setting is not silently ignored: the request is answered with the error.

Anthropic includes this change in its notes for developers migrating from Claude Sonnet 4.6. Before pointing your code at `claude-sonnet-5`, find the places where it uses `budget_tokens` for manual extended thinking and remove them. Sonnet 5 still has a thinking mode, since adaptive thinking is on by default in that model.